**Switching fast mode inside Claude Code's `/fast` dialog**

With the `/fast` dialog open in Claude Code, pressing Tab flips fast mode between on and off. Anyone who wants another key for that switch needs to know which action sits behind it, and the name doesn't mention fast mode: it is `confirm:nextField`. Bind it in `~/.claude/keybindings.json` under the `Confirmation` context, which is the one used for permission and confirmation dialogs.